Oksana packages software for her agency's laptops and needs the exact file that ties the terminal coding tool to the agency's sign-in. She was tempted to trim the lines with empty values.

This is the `managed-settings.json` that connects Claude Code 2.1.336 or later to Claude for Government, where the command-line tool is in early access:

```json
{
  "forceLoginMethod": "gateway",
  "forceLoginGatewayUrl": "https://<claude-for-government-host>/gateway-api",
  "env": {
    "CLAUDE_CODE_DISABLE_NONESSENTIAL_TRAFFIC": "1",
    "DISABLE_TELEMETRY": "1",
    "DISABLE_ERROR_REPORTING": "1",
    "CLAUDE_CODE_DISABLE_OFFICIAL_MARKETPLACE_AUTOINSTALL": "1",
    "ANTHROPIC_CUSTOM_HEADERS": "",
    "CLAUDE_CODE_EXTRA_BODY": "",
    "CLAUDE_CODE_EXTRA_METADATA": "",
    "NODE_TLS_REJECT_UNAUTHORIZED": "1",
    "NODE_EXTRA_CA_CERTS": ""
  },
  "parentSettingsBehavior": "merge"
}
```

The keys `forceLoginMethod`, `forceLoginGatewayUrl` and `env` are required, and so is every variable inside `env`, so the empty lines stay. `parentSettingsBehavior` is for devices that also run Claude Desktop. Oksana replaces the host placeholder with the domain used to access Claude for Government, unless the agency uses its own hostname and must ask its Anthropic representative. `NODE_EXTRA_CA_CERTS` takes a certificate authority bundle path only if devices need one.